A wrong starting point sends an autonomous coding agent's whole trajectory off course, so the agent must infer intent correctly, seek clarification, and put the right questions back to the user. The need arises because people systematically under-specify what they want while holding context the agent lacks. This explanation of why autonomous agents and code-completion tools are held to fundamentally different bars came from Cognition CEO Scott Wu, whose company builds Devin, in a Q&A with Anthropic.